**I'm an early operator at a young company, not one of the founders. I figured Anthropic's founder's playbook was written only for the people who started the business. Is that so?**

No, early operators are part of the intended audience. Anthropic names two groups of readers for the best practices in "The founder's playbook: Building an AI-native startup," published May 14, 2026. The first is founders who are deciding how to architect their company around AI from day one. The second is the early operators who help those founders get there. Despite the word "founder" in the title, someone helping a founder build a company around AI is one of the people Anthropic says it wrote the playbook for.